Two maintainers of an open-source inventory tool disagree. They have written a Model Context Protocol (MCP) server in Rust, and one insists that getting it listed means bundling a compiled binary, while the other wants to keep publishing source code as they always have.

The MCP Registry (currently in preview) accepts either approach, and both are first-class distribution paths for Rust authors. Setting `"registryType": "cargo"` in `server.json`, the server's registry description, distributes source through crates.io, and users need the Rust toolchain to install it. Setting `"registryType": "mcpb"` points to an MCPB package, a prebuilt binary on GitHub or GitLab Releases that users can install with no toolchain.

The decision belongs to the author. Native Cargo support was provided precisely so that Rust authors who prefer source distribution are not forced into the MCPB binary-packaging workaround, so the second maintainer's preference is fully supported.